**Opus 4.8 works, so Sonnet 5 must too, right?**

*Our Claude Managed Agents setup sends `system.message` events fine on Claude Opus 4.8. Since 5 is a bigger number than 4.8, I expected a second agent on Claude Sonnet 5 to behave the same. It errors.*

Version numbers don't carry across model lines, because each line has its own cutoff. For `system.message`, the Opus line is supported from Claude Opus 4.8 onward, the Sonnet line from Claude Sonnet 5.5 onward, and the supported Haiku model is Claude Haiku 5.5. Claude Sonnet 5 is not supported. When an agent's primary model is unsupported, the event is rejected with a `model_does_not_support_mid_conversation_system` validation error. To stay in the Sonnet line, make Claude Sonnet 5.5 or later the second agent's primary model.